Jun, an event planner, asked Claude for a one-page overview of a conference and likes most of it. The venue name has a typo, the tone of the schedule is too formal, and the client expects to see it today. He wonders whether he has to start again with a better request.

He doesn't. In the unified Claude experience, where chat and Claude Cowork share one conversation, work made with Claude Design (visuals, mockups, prototypes, and one-pagers), Claude Slides (presentations), or Claude Docs (documents written with Claude and a team in real time) can be revised in two ways. You can edit the result yourself, or you can tell Claude what to change.

Jun corrects the typo directly and asks Claude to loosen the wording of the schedule. When the page is ready, he either shares it with the client by link or exports it.